# FAQ: MCP tasks outside the Claude Code terminal

An MCP task is a long job that an MCP server runs itself, such as a build or a report export.

**Why was my task cancelled in VS Code after it asked a question?**
In VS Code and local desktop app sessions, Claude Code asks the server to cancel a task when you decline its question or when no form or prompt opens. An `Elicitation` hook that accepts the request prevents this. A claude.ai connector's task in the desktop app is the exception and is handled separately. For the rest, a terminal session is the recommended place to run tasks that ask questions.

**Is a terminal always required to answer?**
No. VS Code can open a form on Claude Code v2.1.346 or later. The desktop app can open a prompt when the task asks before Claude has finished replying to your message.

**A task-only tool fails in my old claude.ai chat. What should I try?**
Open a new chat, because not every existing chat has MCP tasks. The same advice applies to a Cowork session. If the new chat or session fails as well, run the tool from a terminal session.

**Can a subagent start an MCP task in the cloud?**
Yes, in cloud sessions and chats that have tasks. The main conversation must have started the subagent, and the subagent can't be a fork.

**Who receives the result of a cloud subagent's task?**
The answer depends on how long the task takes. The subagent receives the result when the task ends within two minutes, and the main conversation receives it for anything longer.